An embedded engineer is writing a prep checklist for colleagues who will each set up a pocket-computer kit at an offsite. He wants to know which supporting tools they must install by hand beforehand.

For the cwc-makers plugin for Claude Code, which onboards the M5Stack Cardputer-Adv, two dependencies are handled for them. The onboarding scripts auto-install `esptool` on first run. `pyserial` is vendored, meaning included directly, in the upstream `moremas/build-with-claude` repository that `/maker-setup` fetches.

His checklist can therefore leave both off. The item that stays on it is Python 3.10+ on each host machine. Git is optional, since `/maker-setup` falls back to a curl+tar download when git is missing. Each colleague then plugs the device in over USB-C and types `/maker-setup`.